**Client ID and redirect URI for Linked billing**

The client ID and the redirect URI are two values of the developer's OAuth app that a Linked billing integration uses. Linked billing is the beta Claude API feature that bills requests to a customer's own Claude organization. Both values come from the app's page in the Claude Console. All of Anthropic's Linked billing samples need them, in place of the sample client ID and redirect URI.